Use an SDK client without middleware when the Claude API is to handle retries of refused requests, because the SDK raises an error if client-side fallback is in play as well. Two other features reject the retry field: it can't go into batch processing, and it can't go into token counting. For token counts, pass the ID of each model in turn. The field with these restrictions is `fallbacks`, from the server-side fallback beta.